Voice mode in the Claude apps lets you speak to Claude and hear its replies, and it is designed to follow natural speech patterns. There is no need to slow down or insert artificial pauses. When a question has several parts, asking them one after another can work better than asking everything at once. If an answer heads the wrong way, begin talking over it; Claude stops and listens.